"Invalid address" and "Temporary DNS failure" are two delivery errors that the Claude Console can show for an OpenTelemetry destination receiving Claude API spans. Both concern the endpoint's hostname. "Invalid address" likely means that the hostname doesn't exist or doesn't resolve to a public IP address. "Temporary DNS failure" indicates that the lookup itself failed, for instance because the hostname's DNS server returned an error.